The example rule `require-tests-run` in Anthropic's hookify plugin is turned off as shipped. Its YAML frontmatter contains this setting:

```yaml
enabled: false
```

A note at the end of the rule's message gives the condition for switching it on: "Enable this rule only when you want strict test enforcement." The same note describes what the rule does, which is to block stopping if no test commands appear in the transcript.